Where does the work happen when an agent needs a function that lives in your application? In Claude Managed Agents it happens in your process. The session sends an event stating which tool to run (`event.name`) and with what arguments (`event.input`). Your client checks `evaluated_permission`, executes its own implementation if the call is permitted, and sends back what came out. The request is an `agent.custom_tool_use` event, the reply is a `user.custom_tool_result` event, and the feature is called a custom tool. The TypeScript reply looks like this, with `callTool` written by you:

```typescript
{
  type: "user.custom_tool_result",
  custom_tool_use_id: event.id,
  content: [{ type: "text", text: await callTool(event.name, event.input) }]
}
```